At a small game studio, Tomás keeps a spreadsheet listing which automated accounts were let into which workspace and at what level of access. He fills it in by hand, and it is always a few weeks behind.

He can build those rows from the Claude Compliance API instead. The activity feed at `GET /v1/compliance/activities` records `platform_service_account_workspace_member_added` when a service account is added as a member of a workspace.

```
GET /v1/compliance/activities?activity_types[]=platform_service_account_workspace_member_added
```

The record gives him `service_account_id`, the tagged ID of the service account, and `workspace_id`. The column for access level comes from `workspace_role`, the role the service account was given in the workspace, for example `workspace_developer`. That field is optional and can be null, so his script has to cope with records that carry no role rather than assume a value is always there.